Only two boxes stay checked on Sentry's approval screen when setting up the Sentry triage quickstart for Claude Managed Agents: **Inspect Issues & Events** and **Seer**. That browser approval happens in the second step of the flow, and Claude pauses there while the user completes it. Before it comes `uv sync`; after it come `uv run python deploy.py` and then `uv run python run_now.py`. The step itself is `./agents/setup.sh --org <slug> --project <slug>`, with the chosen Sentry organization and project slugs filled in.